**One of our services calls Claude through the OpenAI SDK. Can it be traced?**

Yes, with API tracing. Claude Platform has two kinds of OpenTelemetry tracing, and their client coverage differs. SDK tracing reaches only clients that use the Anthropic SDK, so your OpenAI SDK service falls outside it. API tracing covers any client that calls the Claude API, and that includes the OpenAI SDK.

Someone with Admin permission sets up API tracing by adding a destination in the Claude Console or with the Admin API. If you run both kinds of tracing together, coverage is again any client, the OpenAI SDK included.